**`output_tokens` on an assistant message (Claude Agent SDK)**

The `output_tokens` value inside an assistant message's usage is a placeholder in the Claude Agent SDK. Claude Code builds each assistant message from the usage that the API reported when the response began, at the `message_start` event, so the number predates the generated text. A single API response can yield several assistant messages, and all of them repeat the same placeholder. Per-step input and cache token counts are accurate once duplicates are removed, but real output counts come from the result message.